Editing one string in a project is sometimes only part of a move to Claude Sonnet 5.6. If requests pass through a layer that adjusts them per model ID, and that layer doesn't know the new ID, it might attach settings that Claude Sonnet 5.6 refuses. Code that refers to models by constant has a dependency of its own. Two upgrades cover these cases: a framework or gateway release that recognizes the new model ID, and the latest SDK version, which supplies the Claude Sonnet 5.6 constant.